The cold-start-interview skill in Anthropic's privacy-legal plugin (claude-for-legal) includes a research connector prompt at the end of setup. Claude is told to ask the user to connect a research tool before their first data processing agreement (DPA) review or privacy impact assessment (PIA). Without a research tool, the plugin flags every citation as unverified; with one, it verifies citations against a current database. In Cowork the tool is connected under Settings → Connectors, and in Claude Code the user authorizes it when a skill prompts.